An engineer at a recipe-planning app is automating invites for contractors who join the company's Anthropic organization. He needs to know which secret to request, and he has started writing code to load it from a config file and attach it to each request.

Most Admin API endpoints, the ones under `/v1/organizations/*` that manage the organization, accept either of two API keys. The first is an Admin API key, which starts with `sk-ant-admin` and is created in the Claude Console by an organization admin. The second is an organization-scoped API key linked to a user or service account.

His loading code is unnecessary, because the default SDK client and the `ant` CLI read the key automatically from an environment variable:

```bash
export ANTHROPIC_API_KEY=sk-ant-admin...
```

Some requests refuse API keys. Service accounts, federation issuers and federation rules, for example, require an `org:admin` OAuth token.